**`platform_agent_created`, `platform_agent_updated`, `platform_agent_archived`, `platform_agent_deleted`**

These four values are activity types in Anthropic's Compliance API activity feed, which is read with `GET /v1/compliance/activities`. Each one records a lifecycle event for an agent on the API platform: the agent was created, updated, archived or deleted. They can be passed in the optional `activity_types[]` query parameter, which filters the feed by type and cannot be combined with `exclude_activity_types[]`.

```
GET /v1/compliance/activities?activity_types[]=platform_agent_created
```